Inside a suitably configured Azure Kubernetes Service (AKS) pod, the path in `AZURE_FEDERATED_TOKEN_FILE` points to a service account token projected by Kubernetes. Its signature comes from the cluster's own OIDC issuer, and Microsoft Entra ID did not issue it. When the pod's workload should reach the Claude API by way of Entra, its Kubernetes service account is federated with a user-assigned managed identity. The mechanism that links those two identities is called Entra Workload Identity.